**What exactly is in the "essential" telemetry that Claude Desktop sends? My security lead is worried it includes what people type.**

It doesn't include what people type. In Claude Desktop on third-party (3P), the deployment where the app uses an inference provider that your organization configures, essential telemetry covers three things: crash reports, error stack traces, and performance timings. Those reports carry diagnostic metadata, namely the app version, the operating system, the error type, and redacted stack frames. Prompt and response content is never part of them. Product-usage analytics are a separate category, non-essential telemetry, which has its own key.